**Verifying the Claude Tag HubSpot connector**

The HubSpot connector for Claude Tag can be checked with a single message. Go to a channel where the connector is on, start a new thread, and send:

```text
@Claude what can you access from this channel?
```

Claude replies with a list, and HubSpot appears in it once the connector is live. A new thread is the right place for this check, as new threads pick up the connector on their own.